An instructional technologist at a college is writing a script to save lecture audio from Zoom. He sees that the stream's audio settings are given as bare numbers and wants to know which ones to pass for a recording.

The gap-filling audio recording example in the Zoom plugin's RTMS skill (anthropics/knowledge-work-plugins), which uses the `@zoom/rtms` package, sets five values through `client.setAudioParams` before joining:

```javascript
client.setAudioParams({
  codec: 1,          // L16 (PCM)
  sampleRate: 1,     // 16kHz
  channel: 1,        // Mono
  dataOpt: 1,        // Mixed stream
  duration: 20       // 20ms chunks
});
```

Four of the values are `1`, and each means something different. For `codec` it selects L16 PCM, for `sampleRate` it stands for 16 kHz, for `channel` it means mono, and for `dataOpt` it requests the mixed stream. The fifth, `duration: 20`, asks for chunks of 20 ms, the same length as the silent frames that the example writes into gaps.